One parser handles every person record in a bookstore chain's staff app, and it returns empty emails for half of them. The app reads two Claude Compliance API responses whose shapes differ. A record from List Compliance Group Members has top-level fields:

```json
{"user_id": "user_01WxYzAbCdEfGhJkMnPqRsTu", "email": "priya@example.com"}
```

A record from the user preferences endpoint (beta, Claude Enterprise only) nests differently named fields in a `user` object:

```json
{"user": {"id": "user_01WxYzAbCdEfGhJkMnPqRsTu", "email_address": "priya@example.com"}}
```

Both snippets omit other fields. The app needs a mapping for each shape. For a group member's full name, it looks the person up in the organization users list, `GET /v1/compliance/organizations/{org_uuid}/users`, matching `user_id` to `id` and reading `full_name`. All three endpoints require `read:compliance_user_data` on the Compliance Access Key.